**Exporting all sessions, and missing MCP servers during import**

On third-party (3P) deployments of Claude Desktop, exported session files once covered only the last 30 days by default. As of v2.42304.0, dated 2026-10-15, the default became everything, the export showed what was in the file and what was omitted, and importing such a file likewise began with everything selected; this lives in Settings > Import & export. The same release explained an absence elsewhere: organizations under the HIPAA restriction were no longer offered the third-party app's local MCP servers in Settings › Import.